Registering an address, the tax number, health insurance and the residence permit are the first steps, in that order, that Claude can cover for someone who has moved to a country or a city. The information for each comes from the agency's own page, according to the Claude marketplace listing of the Basic Docs plugin. The component responsible is named `basicdocs-moving`, and the plugin that includes it says it offers no legal advice.